Kenji's engineering firm uses several web domains across its regional offices. He has been keeping a spreadsheet of which ones were confirmed in the company's Claude Enterprise organization, and he suspects it is out of date.

The audit logs of Claude Enterprise give a better record. Each time domain capture is verified for the organization, an `org_domain_verified` event is written, and its `event_info` contains `domain`, the domain that has been verified. There is no entity type on this event, so the name comes from `event_info` rather than `entity_info`. The event was added on 2024-09-04.

As an Owner, Kenji clicks "Export logs" in Organization settings > Data and Privacy and filters on the event name. The export reaches back only 180 days, so older verifications won't appear in it. Audit logs are limited to Enterprise organizations.